`SendMessage` and `ListAgents` are the two tools Claude uses for cross-session messaging in Claude Code: `ListAgents` discovers the target session and `SendMessage` delivers the text. Permission deny rules that name them remove both tools, so Claude can neither list sessions nor send to them:

```json
{
  "permissions": {
    "deny": ["SendMessage", "ListAgents"]
  }
}
```

Denying `SendMessage` has a side effect. The same tool carries messages to subagents and agent-team teammates, so that messaging is removed as well.